A regional controller reviews intercompany differences in three groups, because each group gets handled differently by her team. She dreads receiving one long list of mismatches and tagging every row herself before the real review can begin.

In Claude Cowork, the fix belongs in the prompt: she gives it her own categories. Stating the classification once is enough for the reconciliation workbook to come back already sorted her way. If her groups are timing, rounding and true breaks, she includes the wording "sort the differences into timing, rounding, and true breaks" in her request. The named categories can then drive the next instruction too, as in "For every true break, draft the journal entry with Dr/Cr, memo, and support reference." Her review starts from a workbook arranged in the groups her team already uses.